**Q: I've evaluated a few models for support products myself. What reasons did Assembled give for picking Claude?**

Anthropic's case study says that Assembled, the support operations platform, selected Claude for its superior reasoning, reliability and natural conversational tone. Those qualities were tested when Assembled moved its workflows to Claude during a competitor's outage. Co-founder John Wang said of the result: "Claude performed so well that we're reevaluating our entire model infrastructure. The reasoning capabilities are significantly better, and the conversational tone feels much more natural even out of the box." That judgment is Wang's own, and the case study does not say which Claude model version handled the workflows during the outage.